**A successful ZIP download can still lack files**

Receiving `200` and a ZIP archive from `GET /v1/compliance/apps/code/artifacts/{artifact_id}/versions/{version_id}` in the Claude Compliance API does not mean every file of the Artifact version is inside. Some may be left out, and so may all of them, in which case the `files/` folder is absent from the archive altogether. To learn which of the version's files were included and which were skipped, open the index `files.json` and read its `files` and `omitted_files` fields.